**Which prompt for which dependency question? A guide to Sonatype Guide**

Sonatype Guide connects Claude Code to Sonatype's software supply chain intelligence platform over MCP, the protocol Claude Code uses to reach external servers. It is listed as a plugin in the Claude marketplace and is meant for analyzing the security of dependencies. After the plugin is installed and its API token is set, users drive it with plain-language prompts, and the right prompt depends on the question.

*To learn what is wrong with one known version.* Name the library and release. The listing's example is "What vulnerabilities exist in log4j 2.14.0?"

*To check a whole project.* Point at the dependency file, as in "Scan my package.json for vulnerable dependencies". This uses the plugin's ability to scan a project's dependencies for known vulnerabilities.

*To pick a version.* Ask for a secure version recommendation: "What's the most secure version of lodash?"

*To judge a component on more than vulnerabilities.* The plugin can evaluate open-source components by security, licensing and quality metrics. A prompt such as "Evaluate the quality and licensing of this npm package" asks for the licensing and quality side.

Each of these tasks is carried out from within the editor, so the developer does not switch tools. The token that these prompts rely on comes from guide.sonatype.com and is provided through the `SONATYPE_GUIDE_TOKEN` environment variable.